Managed Agents (beta) is on by default for API organizations, so when access is refused there are two things to ask the organization's admin: whether the feature was turned off, and whether the API key was restricted. Anthropic's knowledge-wiki quickstart, which runs entirely on Managed Agents memory stores, agents, sessions and dynamic workflows, gives users this advice for a permission error raised by `client.beta.memory_stores.create`.